The admin and developer roles give different access to OpenTelemetry destinations, the settings that tell the Claude API where to send spans. In a Claude Console organization, an admin can add and change destinations, while a developer can view them. Claude Models on Google Cloud (Anthropic managed) makes a similar split through IAM roles: `roles/claude.admin` lets you open the Console and add and change destinations, and `roles/claude.user` lets you view them with the API.